**`chmod 600` on `reviewer.env`**

The command below creates the environment file of the Claude Cookbook's scheduled repository reviewer (`scheduled_review.py`, Python Claude Agent SDK) as an empty file and restricts its permissions:

```
touch /srv/reviewer/reviewer.env && chmod 600 /srv/reviewer/reviewer.env
```

Run it before the API key goes in, and only afterwards add the `export ANTHROPIC_API_KEY=your_key_here` line. The cron job sources this file to get the key. The key must stay out of the crontab line itself, because anyone who can list the crontab can read what is written there.